Environment separation is a common way to use Claude Platform workspaces, the divisions of API usage within one organization. It gives each stage of a software lifecycle its own workspace. Development holds testing and experimentation and runs with lower rate limits. Staging holds pre-production testing, with limits that resemble production. Production serves live traffic with full rate limits and monitoring. Billing and administration stay centralized in the organization across all three workspaces.